**Q: Hi! Our recurring Claude Code Security scans seem to have changed frequency, and I think one project's stopped altogether. What should I search for in the activity log?**

Two activity types in the Compliance API feed, `GET /v1/compliance/activities`, cover changes to recurring scan schedules.

`claude_code_security_scan_schedule_updated` is recorded when a schedule is set or replaced for a project. It carries `scan_project_id` and a `cadence` string. Setting a schedule for the first time and replacing an existing one both produce this type, so it's the one to check for the frequency change.

`claude_code_security_scan_schedule_deleted` is recorded when a project's schedule is deleted. It carries `scan_project_id` and has no `cadence` field. Check it for the project whose scans stopped. Both types include an `actor` identifying who made the change.